# Review comments on a draft runbook for EFS storage on Amazon S3

A team drafted a runbook for customer-owned storage in Enterprise Frontier Safeguards (EFS, in beta), which keeps Sealed Safety Data in the team's S3 bucket. The Claude Console's **Connect storage** dialog provides the setup file and deploy command. Three draft steps need correction.

**Draft step 1:** "If someone changed `RoleDigest` in the CloudFormation command and **Test setup** reports that Anthropic could not assume the verify role, delete the stack and redeploy."

Deletion is right in one case of three. First compare the successfully deployed stack's **Created time** with your first deploy for this bucket. If they match, delete the stack, which leaves its bucket and KMS key behind. Then remove that unused bucket and any failed stack carrying the name in the dialog's command, and run the dialog's command with the dialog's file. For an older stack, read `BucketName` on **Outputs**. Another bucket there means that you leave the stack untouched and run the dialog's command for this bucket. This bucket there means that the deploy changed a stack belonging to another bucket, so run nothing further and contact your Anthropic account team at once.

**Draft step 2:** "If our bucket with roles like `anthropic-efs-ingest` is refused for Transcripts and Safety Cases, update it with the setup file and retry."

A bucket with fixed role names can't receive them. Retrying doesn't help, and the setup file shouldn't be used to update it. Change to a new bucket, and select it under both **Sealed Safety Data storage** and **Safety Case and Transcript storage** before saving. On Claude Platform on AWS, ask the account team first.

**Draft step 3:** "Run whatever file the dialog provides."

Add one exception: a file with fixed role names must not be run. Contact your Anthropic account team about it.